**Q: Markifact's DV360 plugin for Claude is report-only, right? It can't actually create anything?**

No, it is not limited to reports. According to its listing in the Claude marketplace, Markifact's Display & Video 360 MCP builds three kinds of object in Display & Video 360 (DV360): campaigns, insertion orders and line items. Reporting is one part of what the plugin, listed as Display & Video 360 by Markifact, is described as doing, alongside creating and managing. One condition applies to the building work. The listing states that every change waits for the user's approval, so a new campaign, insertion order or line item is held until the user agrees to it.